The `EXAMPLES` string in Anthropic's Acme Insurance customer support agent, a Python chatbot on the Claude API, contains five sample interactions, and each handles a different task. Example 1 declines commercial insurance, a product Acme does not offer. Example 2 gives business hours. Example 3 describes car insurance, and example 4 describes electric car insurance. Example 5 starts a quote by asking the customer about the vehicle and the primary driver.